Priya, a freelance developer, has been hired to connect a dental clinic's booking tool to Zoom. She knows which Zoom calls the tool will make, but not which permissions to ask for, and she wants one list that matches permissions to calls.

That list exists in the Zoom plugin, a partner-built Claude plugin for planning, building and debugging Zoom integrations, kept at `partner-built/zoom-plugin` in Anthropic's `knowledge-work-plugins` GitHub repository. Its OAuth skill includes the reference file `skills/oauth/references/classic-scopes.md`. The file covers Zoom's classic OAuth scopes, the named permissions that an app holds. Each entry gives the scope name, a short description and, in most cases, the associated APIs. For example, `phone_sms:write` appears with Post SMS message.

Priya can look up each call she needs and note the scope above it. The file says it draws on https://developers.zoom.us/docs/integrations/oauth-scopes/.